Whether an organization may send data through claude.ai or the Claude API, Anthropic's first-party products, guides which form of Claude Desktop fits. If it may, standard Claude Desktop on a Team or Enterprise plan is the simpler deployment and receives new features sooner. When security, regulatory, or contractual requirements rule those products out, the mode built for the situation is Claude Desktop on third-party (3P), which sends model inference to a provider that the organization configures.